A property-management app has Claude attach inspection photos to a listing site. The developer restricted uploads using the SDK's built-in path checks and tested everything on a laptop. In production the browser lives in a different container, and she wants to know whether the restriction still means anything.

It doesn't protect that browser. The browser toolset in the Claude Python and TypeScript SDKs (beta) ships a file policy named `BetaLocalFilePolicy` in Python and `BetaNodeFilePolicy` in TypeScript. It examines paths on the filesystem of the process that runs the SDK. A remote browser, meaning one that shares no filesystem with that process, reads from and writes to a filesystem of its own. The policy thus inspects one disk while the upload is read from another.

She should leave `file_upload` off until her driver checks upload paths where the browser runs, using its own `BetaFilePolicy`.